**Why do I keep seeing an `@` in some Claude model IDs on Agent Platform? My config has `claude-haiku-4-5-20251001`.**

The `@` is how Claude Models on Google Cloud (Google managed) separates the model name from the snapshot date for models earlier than Claude 4.6. If you're migrating from Claude Models on Google Cloud (Anthropic managed), replace the hyphen just before the date with `@`. Your Claude Haiku 4.5 entry changes like this:

```text
claude-haiku-4-5-20251001  ->  claude-haiku-4-5@20251001
```

Only that one hyphen changes, and the others in the ID stay. The rule is limited to models earlier than Claude 4.6. Later models have IDs with no date on the Google managed offering, such as `claude-sonnet-4-6` for Claude Sonnet 4.6.